Per-host verification applies when a Claude Enterprise MCP tunnel runs on several hosts or clusters. The engineer reads the log of `mcp-proxy`, the stack's proxy, on every one of them, and the member keeps repeating the tool call in claude.ai until each log has gained a new `request completed` line. The exception is a procedure that names the install to test, in which case the all-hosts check isn't required.